**First-day checklist: running the Claude API from a Python laptop setup**

A developer joining a project that calls the Claude API through Anthropic's Python SDK can work through these steps in order.

1. **Get the package.** Run `pip install anthropic`. The module has the same name, so scripts begin with `import anthropic`.

2. **Provide credentials outside the code.** A client built with no arguments looks to the environment for them. Any of three things works: the `ANTHROPIC_API_KEY` variable, the `ANTHROPIC_AUTH_TOKEN` variable, or a profile created by `ant auth login`. For local development this no-argument form is the preferred one, and a key should not be written into the source.

   ```python
   import anthropic

   client = anthropic.Anthropic()
   ```

3. **Check whether the key belongs to one workspace.** If it is not scoped to a single workspace, name the workspace in the `anthropic-workspace-id` header, passed through `default_headers`:

   ```python
   client = anthropic.Anthropic(
       default_headers={"anthropic-workspace-id": "wrkspc_..."}
   )
   ```

4. **Know how long a request may wait.** Out of the box the request timeout is 10 minutes. A request that runs past it produces `anthropic.APITimeoutError`, and timeouts are retried according to the `max_retries` setting.

5. **Know what is already retried.** Before adding a retry loop, note that the SDK has one. Connection errors and responses with status 408, 409, 429 or 500 and above are attempted again automatically. The wait between attempts grows through exponential backoff, and the default is 2 retries.

Steps 4 and 5 need no code, since both describe the behavior of the client created in step 2 or step 3.